The owner of a live auction assistant on the Claude API would pay for quicker replies, though only up to a set amount per task. His developer wonders whether the paid speed option belongs in the tests.

That option is fast mode. In a measured latency search it becomes a fourth axis beside model, effort and thinking in three cases: the cost limit per task admits it, the owner asked what it buys, or it is paired with savings that could keep total cost per task within the limit. A smaller model is one such saving.

If neither of the first two cases applies and no pairing looks promising, she leaves it unrun. The options table lists it as "not tried: above your cost limit", with its current price beside it.